**`syncSpecificTransactions` and its confirmation gate**

`syncSpecificTransactions` is the TRES mutation that syncs transactions to the connected ERP. Before each call, the `tres-invoice-bill-matching` skill in the TRES Finance plugin for Claude Code has Claude ask "Sync this transaction to {erpName} now? (y/n)" and wait for an explicit yes.

```graphql
mutation Sync($txIds: [String]!, $entityType: String!) {
  syncSpecificTransactions(transactionIds: $txIds, entitySourceType: $entityType) { status }
}
```

`entitySourceType` mirrors the `entityType` used in the preceding `matchApAr` call. The skill gives sync its own gate because the call is visible in the ERP and harder to undo than the match itself.